Some three-statement templates specifically require public company data drawn from regulatory filings, namely SEC forms 10-K and 10-Q. Only in that case does Claude need the detailed extraction guidance, and for other templates the guidance is unnecessary. It lives in the file `references/sec-filings.md`, which is linked from the 3-statement-model skill in the model-builder plugin of Anthropic's anthropics/financial-services GitHub repository.